Reusing disclosed documents for another matter, another claim, or a commercial purpose without permission amounts to contempt in England & Wales, according to the `/claim-chart` skill in Anthropic's litigation-legal plugin. By the skill's account, such documents are confined to the proceedings in which they were disclosed, unless a document has been read in open court, the disclosing party consents, or the court grants permission. The skill calls this limit the implied undertaking and cites CPR 31.22 for it.